In an interactive fiction game, a home-made router sends dramatic scenes to a large Claude model and small talk to a cheaper one, turn by turn within the same story. Costs fell less than expected, and the narrator sometimes seems to lose its line of reasoning.

Changing models inside a conversation has two costs on the Claude API. The switch cold-starts the prompt cache, so the story's cached prefix no longer helps. And where the new model cannot read the old model's thinking blocks, it runs on without that reasoning. Any multi-model design that routes a single conversation between models inherits both costs.

The fix is to switch between conversations: choose a model when a story starts and keep it. For turns of mixed difficulty, per-message effort, where it is accepted, changes effort between user turns and keeps the cached prefix.